**Reviewing a finished foreground subagent in Claude Code**

How long a foreground subagent ran is in `totalDurationMs` (wall-clock), and how many tools it called is in `totalToolUseCount`, which leaves out `SubagentHandback`. Its final text blocks are in `content`, replaced by a short note if the report went through `SubagentHandback`. The run's identifier is `agentId`, its state is `status`, its starting model is `resolvedModel`, and `modelsUsed` appears only when the model changed mid-run. Token figures for the last API request, not the entire run, are `totalTokens` and `usage`. A Claude Code PostToolUse hook gets all of this in the `Agent` tool's `tool_response`.

```json
"totalDurationMs": 48211,
"totalToolUseCount": 7
```